Each Monday, Keiko, a lab manager, wants to see which protocols and data sheets in Google Drive were touched since she last checked. She saved a marker from her previous check and needs the request that picks up from there.

That request is `GET /changes` in the Google Drive API v3. The endpoint reference in the google-drive plugin of the anthropics/claude-tag-plugins repository lists it as the call that fetches changes made since a cursor, the token that marks a position in the log of modifications. The cursor goes in the `pageToken` parameter, and `pageToken` is required, so every call must carry one:

```bash
curl -sS "https://www.googleapis.com/drive/v3/changes?pageToken=SAVED_TOKEN" \
  -H "Authorization: Bearer ${GOOGLE_ACCESS_TOKEN}"
```

Someone with no saved cursor yet obtains the initial one from `GET /changes/startPageToken` before calling `GET /changes`.